# Same meaning, different bytes: equivalence in Claude API preserved thinking

Preserved thinking on the Claude API ties each `thinking` block's `signature` to the conversation that came before the block. On replay, a prefix check confirms that this conversation is unchanged. "Unchanged" is looser than byte-for-byte equality, and the differences that it forgives fall into four groups.

**Text.** Message content written as a plain string and the same content written as one text block are interchangeable. Whitespace at the beginning or end of a text block is disregarded, and so is a text block made only of whitespace.

**JSON encoding.** The order of keys in an object is ignored, and `1` equals `1.0`. These two Python serializations produce different strings, yet the check treats them alike:

```python
import json

first  = json.dumps({"path": "a.txt", "limit": 1})
second = json.dumps({"limit": 1.0, "path": "a.txt"})
```

**Media by URL.** An image or document URL may be rotated or re-signed between requests. The equivalence is conditional: it holds only when the replacement address serves the same bytes as the original.

**Transport and caching fields.** A `cache_control` marker may be added, relocated or deleted at any position in the request. The fields `metadata`, `stream` and `service_tier` sit outside the compared prefix today, so one turn can stream and the next can arrive unstreamed.

Consider a client that stores the first user message as a string, reloads it as a single text block with a trailing newline, refreshes the signed link to an unchanged PDF, and moves its cache marker to the newest message. A raw diff reports four changes, and none of them fails the prefix check.